A brewery's fermentation troubleshooter sends `thinking`, an effort level and a task budget. In staging its requests succeed, but production rejects the same body with a 400 error once backup models are listed.

The two environments send different betas for server-side fallback on the Claude API. Under `server-side-fallback-2026-07-01`, each attempt resolves `thinking`, `speed`, `output_config.effort` and `output_config.task_budget` in three steps:

1. The value on the `fallbacks` entry.
2. The request's value, when the fallback model supports it.
3. The fallback model's default, with no error.

Production uses `server-side-fallback-2026-06-01`, where `thinking`, effort or a task budget that the fallback model doesn't support returns a 400 error. The brewery can move to the 2026-07-01 header, or stay and set the whole field on the entry. Even with the newer beta, an invalid value on a supported field returns a 400.